A recipe-planning startup hands its chat logs to a contractor, who replays them through a separate, unrelated Anthropic account to test new prompts. The calls go through without complaint, yet the model's earlier reasoning seems to be missing from the replayed conversations.

Account binding explains this. Claude Fable 5.2 and Claude Mythos 5.2 return their reasoning in thinking blocks, and such a block works only in the account that produced it or in an account linked to that one. If some other account sends the block back, the API removes it before the model sees the conversation. No error is raised, and the request succeeds. To keep the reasoning intact during the replay, the team needs to send those conversations from the originating account or from a linked one.